**Q: I assumed Claude Code in auto mode can't push to my default branch. True?**

Not true. Auto mode's classifier, the separate model that reviews most actions before Claude Code runs them, allows pushes to any branch of the repository you're working in, and the default branch is included.

One exception applies. If some other branch has a name that marks it as a deploy target, such as `production` or `gh-pages`, the push doesn't get that general allowance. The classifier evaluates it on its own terms instead. Force pushing is a different matter and is among the things the classifier is designed to block. Auto mode's guardrails are still evolving, so these rules can change.